In the **Sign-up with Claude** column of the Claude Console, **Test link only** doesn't tell you whether a submitted connector was approved. An approved connector keeps that status until Anthropic turns on the **Continue with Claude** dialog box, part of the signing in with Claude beta. Don't submit the connector a second time. Contact Anthropic support to find out whether yours was approved.